The threat model in a payments team's Claude Security project reads differently from how Kwame remembers writing it. As the team's security architect, he has started saving a copy every Friday to spot other people's edits.

The Claude Compliance API activity feed records those edits. A change to a scan project's knowledge document, such as its threat model, appears as `claude_security_knowledge_document_updated`, returned as a `ClaudeSecurityKnowledgeDocumentUpdated` object. Kwame requests only that type:

```http
GET /v1/compliance/activities?activity_types[]=claude_security_knowledge_document_updated
```

Every such activity carries `actor` (who made the change), `memory_id` (the changed document, for example "mem_..."), `scan_project_id` and `workspace_id`. It may also include `memory_version_id`, which is optional and nullable. Kwame keeps the activities whose `memory_id` matches his threat model, and continues through the pages until `has_more` is `false`.